# Design note: what the first-week-plan skill specifies

Claude can turn a request that worked into a skill, a saved set of instructions for one task. The person sends a message in the same chat, opening with a line such as "Turn this request into a skill called first-week-plan," and goes on to say what the skill should ask for, use and produce. In the example from Claude Academy's HR tutorial, the resulting skill reads:

```
/first-week-plan  Draft a new hire's first-week plan from the team template.
1. Ask for the new hire's name, role, location, and start date.
2. Build the plan from the onboarding template, the hiring manager's notes, and the leave addendum for that location.
3. Mark anything still to confirm, cite the files used, and list assumptions at the end.
4. Create the plan as a doc. Do not send invitations or messages.
```

Apart from the doc format, every element traces back to something the creating message stated.

**Inputs.** Four details change from one hire to the next, so the skill collects them first. Location has a second use, since it selects the leave addendum.

**Sources.** Step 2 names three: the template, the manager's notes and the addendum for the hire's location.

**Gaps and evidence.** Step 3 keeps the draft checkable. Citations let a reviewer trace each point to a file, the closing list of assumptions shows where context may be missing, and flagged items become questions for the hiring manager.

**Output and limits.** A doc fits because the hiring manager will work from the plan. The last sentence is an explicit prohibition on invitations and messages.

Name, inputs, source files, handling of gaps, citations and assumptions, and forbidden actions are all things such a message can spell out.